**Two kinds of BAA, two different limits on EFS for Bedrock**

*Does it matter who signed our Business Associate Agreement, the cloud provider or Anthropic, when it comes to Enterprise Frontier Safeguards on Bedrock?*

It matters, because each case has its own rule. If the Business Associate Agreement (BAA) is with your cloud provider, it gives no permission to use Enterprise Frontier Safeguards (EFS) for traffic that includes protected health information (PHI). Keep PHI traffic away from EFS on Amazon Bedrock with or without that agreement. If the BAA is between your company and Anthropic, the limit is on availability: your organization can't currently get EFS on Bedrock. The first rule concerns what the traffic contains, and the second concerns whether your company can use the beta on Bedrock at all.